How small did the conversation become? A developer of a hiking-expedition planner wants that number after each automatic summary, and currently guesses it by counting the summary's characters.

The Claude Messages API reports it. Under threshold compaction (beta header `compact-2026-01-12`), which replaces older context with a summary at a token threshold, `usage.iterations` lists each sampling iteration. When a compaction happens, the `compaction` iteration comes first and the main `message` iteration follows. The token counts of the final entry reflect the effective context size after compaction.

```json
{
  "iterations": [
    { "type": "compaction", "input_tokens": 180000, "output_tokens": 3500 },
    { "type": "message", "input_tokens": 23000, "output_tokens": 1000 }
  ]
}
```

Here the planner should read the last entry, with 23,000 input tokens. Adding all entries together answers a different question, namely how many tokens the request consumed and was billed for.